**Dana is in both the Design and Contractors groups. If I delete Contractors' setting on a plugin, what applies to her?**

She falls back to whatever else covers her. With the Plugins API for Claude Enterprise, you remove a group's installation setting on an organization-owned plugin by placing the group's `rbac_group_` ID in the target slot:

```
DELETE /v1/organizations/plugins/{plugin_id}/installation_settings/rbac_group_01F3xQqQzXyWvUtSrQpOnMlK
```

Members of that group then get the organization-wide value or the setting of another group they belong to. For Dana, a setting held by Design can take over, and the organization-wide value is the fallback if no other group of hers has one. The call needs the `write:plugins` scope. It returns `404` when the group you name holds no setting of its own on that plugin.